**I thought the TRES validation skill only pulled deposited tokens from DeBank's DeFi data and ignored rewards. Is that so?**

No, it extracts both. The `tres-asset-balance-validation` skill in the TRES Finance plugin for Claude Code reads DeBank's `all_complex_protocol_list` response and goes through each protocol's `portfolio_item_list`. From there it takes `asset_token_list` for supply tokens and `reward_token_list` for rewards. Each position gets a label built from two fields: the protocol's `name` and the item's `name`, where the item name is something like "Lending" or "Liquidity Pool". These labelled DeBank positions are then compared with the positions that TRES reports.